The 16,384-token output cap, a limit on how many tokens a turn can produce, ended many agent attempts in Anthropic's repository-task benchmark, and few of those attempts passed. Claude Opus 5.5 had 66 attempts ended by the cap, of which 1 still passed. Claude Fable 5.1 had 117 with 9 passes, and Claude Fable 5.2 had 226 with 20 passes.